In a ferry operator's storage bucket sits one object called `latest`, overwritten by whichever route finished last. Each route is a child organization running a Claude-based timetable assistant, and the object is supposed to be the reference for proving that Anthropic's access history only ever grew.

The object is a saved checkpoint of the Access Transparency transparency log (beta, eligible customers, read through the Compliance API). A checkpoint is a signed statement committing to every entry so far, and it belongs to one child organization's log. A checkpoint from the northern route therefore cannot serve as the starting point for the southern route.

The developer should keep one saved checkpoint per child, for example named by organization UUID. With Anthropic's verifier, `axt-verify --save FILE` writes the checkpoint a run verified, and `--from FILE` later makes that same child's log prove it still extends it.